**Non-engineers who build software at Mid-Ohio Food Collective**

Mid-Ohio Food Collective, Ohio's largest food bank, also makes FreshTrak, a software platform used by pantries, soup kitchens, shelters and food banks. Anthropic's case study of the organization describes how Claude brought staff from outside engineering into that work.

One example comes from technical support. A team member who was not an engineer was set up on Claude Tag, the Claude product that the team briefs in Slack and that works through the FreshTrak codebase and opens pull requests. She was talked through her first task over the phone. By the time Mark Mollenkopf, Director of Software Engineering, got home, her pull request was waiting in Slack, and it went to production the next day. "She's not an engineer. She is now," Mollenkopf said.

Her colleagues in support turn to Claude chat when something unusual breaks. They ask Claude to look through the codebase for the likely cause, which, according to the case study, gets them to the origin of an issue faster.

Other staff prototype with Claude on their own and pass working ideas to engineers, who ship them. The Director of Research and Nutrition built a feature in which a person photographs the contents of their refrigerator and pantry and receives healthy recipes they can make with what they already have. Engineering moved her prototype into production in days.

Business analysts follow a similar route. Mollenkopf recounted that one analyst spent several hours at a food bank in northeast Ohio, held a voice mode conversation with Claude during his two-and-a-half-hour drive home, and had a working prototype to send by Monday morning.